**Q: My understanding is that the thesis and risks pages in the initiating-coverage template get three charts, one being a 2×2. Correct?**

Correct. The report template of the initiating-coverage skill, in Anthropic's anthropics/financial-services repository, lists three charts for Investment Thesis & Risks on pages 3-5, numbered 4 to 6 in its chart list.

Chart 4 shows TAM (total addressable market) growth and opportunity as a stacked area chart. Chart 5 is the one you have in mind, a competitive positioning matrix drawn as a 2×2 with bubbles. Chart 6 shows the margin expansion pathway, and the template allows either a waterfall or a line chart for it.